**`/resume` and background sessions in Claude Code**

`/resume` began supporting background sessions in Claude Code 2.1.144. Sessions started with the command below, or from agent view, appear alongside interactive sessions and carry a `bg` marker.

```bash
claude --bg
```

The release also changed which model a resumed session uses. It keeps the model it was already using, instead of picking up a `/model` choice made in another session.